**I'm adding client-side validation before our Claude Tag Bundle updates go out. What list sizes should I check for repos and plugins?**

Two numbers apply in the Claude Tag API (beta, Claude Enterprise organizations only), and both concern updates that add something:

- **Repositories:** a list that gains an entry can hold 1000 entries at most. Going over returns `repository_limit_exceeded`.
- **Plugins:** a `plugin_ids` list that adds a plugin can hold 200 distinct IDs at most. Going over returns `plugin_limit_exceeded`.

Each error has status `400`, and the fix for each is a list that fits the limit. Your check won't catch every case, though: `repository_limit_exceeded` also covers limits on how many GitHub accounts, or repositories in one account, a Bundle can hold access to.